Should a new feature run on Claude Haiku 5.5, rated Fastest in comparative latency, on Claude Sonnet 5.6, or on Claude Fable 5.2 at $8 input and $40 output per million tokens? The decision depends on what the model can do, how quickly it responds, and what it costs. Claude Platform frames the choice around those same three things, capabilities, speed, and cost, in its guide named "Choosing the right model" (https://platform.claude.com/docs/en/about-claude/models/choosing-a-model).